**If my scheduled agent emails its report, does it lose the outcome?**

*I heard that runs acting on external systems should begin with a plain message. Mine writes a report and then emails it, and another one closes stale tickets.*

Those two jobs get different answers in Claude Managed Agents scheduled deployments (beta, header `managed-agents-2026-04-01`). The ticket closer changes records in an outside system, like filing or escalating tickets would, so it leaves no artifact for the grader to score. Start that run with `user.message` in `initial_events`. The report writer keeps `user.define_outcome`: a run producing a report, a dataset or a PR retains its outcome even when it then emails or posts the result.